**Q: What goes in the assignment gap warning that `ip-clause-review` puts at the top of a memo?**

The `ip-clause-review` skill in Anthropic's claude-for-legal `ip-legal` plugin gives Claude a template headed "⚠️ ASSIGNMENT GAP" with four parts:

- **The issue:** the contract section that assigns the IP and its specific defect, for example "'agrees to assign' rather than 'hereby assigns,'".
- **Risk:** this kind of gap surfaces in M&A diligence years later, and the counterparty or a successor may hold residual rights in work product the company thought it owned.
- **Proposed redline:** specific replacement language.
- **Escalation:** the approver for assignment-scope gaps.

The approver comes from the practice profile, the file describing the team's practice, stored at `~/.claude/plugins/config/claude-for-legal/ip-legal/CLAUDE.md`.